**Q: As far as I can tell, the Claude Java client makes me pick: `fromEnv()` for automatic credentials, or `builder()` for custom headers. What if I need both?**

You don't have to pick. In the Anthropic Java SDK, `fromEnv()` is also a method on the builder, so you can load credentials from the environment and keep configuring in the same chain.

A key that isn't scoped to one workspace is the case that uses this combination. The client takes its credentials from the environment and adds the `anthropic-workspace-id` header:

```java
AnthropicClient client = AnthropicOkHttpClient.builder()
    .fromEnv()
    .putHeader("anthropic-workspace-id", "wrkspc_...")
    .build();
```

Replace `wrkspc_...` with your workspace id. Needing a header is therefore no reason to fall back to `.apiKey(...)`, which is meant only for injecting one particular key.